A researcher has been working for hours in one Claude Code session, and the conversation has been compacted. He wants the skills he was using earlier to be available to Claude again and isn't sure whether he needs to start over.

The command he needs is `/reload-skills`:

```
/reload-skills
```

It re-sends the full skill list to Claude, which is how to get skills back after compaction. Claude Code 2.1.299 improved the command so that it says this. The change in that release is to what `/reload-skills` tells the user about itself: it now states that the full list is re-sent, making the link to compaction easier to discover. The researcher can run it in his compacted session to put the complete skill list in front of Claude again.